**When a chart may go into a deck as an image**

Sankey, network and chord diagrams have no native form in PowerPoint, and chart types like these are the only ones that Anthropic's `pptx` skill (anthropics/skills on GitHub) lets Claude insert as images. A missing library feature is not an excuse: a trendline or error bars should be produced by computing the extra series or by post-processing the OOXML that `pptxgenjs` generates. All other charts stay native, including combos, which are described by an array of `{type, data, options}`. The method that builds them is `addChart()`.